**`Cannot find module`, `ENOENT` and `Connection closed`**

These errors can appear in the TypeScript client from the Model Context Protocol (MCP) "Build an MCP client" tutorial, and each points to a different check. `Error: Cannot find module` calls for looking at the build folder and confirming that TypeScript compilation succeeded. `spawn uv ENOENT` or `spawn node ENOENT` calls for ensuring that the `uv` or `node` command is available. `Connection closed` calls for checking the server path and running the server command directly to see whether it starts.